`permissionDecision` is the field a Claude Agent SDK hook callback uses to rule on a tool call, with values such as `'allow'` and `'deny'`. When more than one hook matches the same event and returns a decision, the most restrictive result applies. If one `PreToolUse` hook allows a call and another denies it, the call is stopped. Matching hooks run in parallel and can finish in any order.